**Who sends the bill for Claude usage?**

A finance manager learns that the engineering group wants to adopt Warp, an open platform for building and running cloud software factories that is listed on the Claude Marketplace. Her company already pays Anthropic for Claude, and she asks whether Claude usage inside Warp can be billed by Anthropic too.

Warp supports linked billing, a feature in beta. It comes with a condition: Anthropic must bill the company's Claude Platform organization directly. If it does, the company can link that organization in Warp, and Anthropic then bills the company for the Claude usage there.

Her first step is therefore to confirm that Anthropic bills the Claude Platform organization directly. After that, the link is made in Warp. Any subscription that Warp charges is still billed separately.